Asset upload, in the Canva API reference of the canva-creator skill (Anthropic's small-business plugin), is a three-step process for product photos stored on the user's Desktop or file system.

```
POST /asset-uploads
{ "name_base64": "<base64(filename)>", "types": ["image/jpeg"] }

PUT <upload_url>
Content-Type: image/jpeg
Body: <raw file bytes>

GET /asset-uploads/{job_id}
```

The first call returns a job ID and a presigned `upload_url`. The second sends the file there. The third is polled until `status == "success"`, when `asset.id` is captured. Files can be up to 100 MB and must be `image/jpeg`, `image/png` or `image/webp`.